The `aws_role` execution identity tells Claude Platform on AWS which IAM role in your AWS account a scheduled deployment run uses to create its session. Scheduled deployments are the Claude Managed Agents beta feature for cron-based runs. The identity is set on the agent, in its `execution_identity` field, when the agent is created:

```json
{"type": "aws_role", "role_arn": "arn:aws:iam::123456789012:role/example-role"}
```

A request to create a deployment for an agent that lacks this field fails with a 400 error.